A CRM connection gives Claude access to a team's deal records when it builds competitive battlecards, the per-competitor reference cards that sales reps use. HubSpot and Salesforce are examples of CRMs (customer relationship management systems) that can be connected. Once the connection is in place, Claude can pull closed-lost deals automatically, meaning the opportunities that closed without a sale, and use them as material for the battlecards.